The secure sign-in form is a prompt that Claude may show when a website asks for a login inside the built-in browser, the browser that opens beside a conversation in Claude Desktop. The user checks the site's address on the form, then either enters their details or declines, and the browser fills the details in on the site. The form is designed to keep the password out of the conversation with Claude. Some risk remains: Claude may be able to read an entry that the site displays, and after sign-in Claude can act as the user on that site.